**Mail search still works after a revoke**

Olu, a Microsoft Entra administrator at a property management company, revoked `Mail.Read` from **M365 MCP Server for Claude**, one of the two apps behind Claude's Microsoft 365 connector. The next morning, a leasing agent mentions that Claude just found an old tenant email in Outlook for her. Olu suspects the revoke didn't save.

It may have saved correctly. Revoking one Microsoft permission doesn't always stop a connector tool, because another permission can cover the same tool. Outlook search is an example: it can keep working through `Mail.ReadWrite` after `Mail.Read` is revoked.

Before revoking anything, Olu should check whether another approved permission covers the tool he wants to stop. On Team and Enterprise plans, an Owner can also set the tool to **Blocked** under **Organization settings > Connectors** in Claude, so Claude can't use it through this connector for any member.